**Second hard stop in the manufacturing quote skill: what is it?**

Restricted data. The `supplier-quote-request` skill in Claude for Manufacturing has two hard stops, meaning conditions that block the work outright; the first is a revision mismatch. The second rule states that ITAR, EAR, export-controlled or otherwise restricted technical data must not be assembled into an outbound package without an explicit gate. The wording "otherwise restricted" extends the rule beyond the two named regimes. Like the revision stop, it is blocking, and user insistence does not downgrade it to a warning. It also takes effect early: Claude is instructed to stop before the package is assembled, not merely before it is sent to a supplier.